**Q: I have 29 days from when my Claude batch finishes to download the results, right?**

The 29 days are correct, but the starting point is not. In the Message Batches API the window is counted from the moment the batch was created, recorded in its `created_at` field. The `ended_at` timestamp, which marks when processing finished, plays no part.

Because processing can take up to 24 hours, the time left after completion may be somewhat shorter than 29 days. When the window closes, the results can no longer be downloaded. If an older batch's results seem to be missing, compare today's date with `created_at` first.